**Short-lived collector tokens that expire too soon**

Isaac's telemetry collector accepts tokens that last 20 minutes. His Claude Code setup uses dynamic headers, meaning authentication headers that Claude Code refreshes periodically instead of keeping fixed. In long sessions the token runs out before a new one is fetched, and he has been restarting Claude Code to get around it.

The refresh schedule is controlled by `CLAUDE_CODE_OTEL_HEADERS_HELPER_DEBOUNCE_MS`, part of Claude Code's OpenTelemetry configuration. It sets the interval for refreshing dynamic headers in milliseconds, and the default is 1740000 ms, or 29 minutes. That is longer than Isaac's 20-minute tokens last, so he shortens it to 15 minutes:

```bash
export CLAUDE_CODE_ENABLE_TELEMETRY=1
export CLAUDE_CODE_OTEL_HEADERS_HELPER_DEBOUNCE_MS=900000
claude
```